**Worked example: following a test failure with TestDino**

Suppose a developer has an AI coding agent connected to the TestDino MCP server, the remote server that makes TestDino test data available to agents. The prompts below are examples from the TestDino Plugins README, placed in an order that a debugging session might take.

The developer first confirms access:

```text
Use the TestDino connector. Call health and tell me which projects I have access to.
```

The answer should state who the developer is, what scope the connector has, and which `projectId` values are available for follow-up prompts. Validating access and discovering organizations and projects are both among the server's capabilities.

Next come the recent results:

```text
Show test runs from the last hour
List failed test cases from the latest run
```

Test run analysis lists runs and allows failures to be reviewed by branch, commit, author, environment and time range.

One of the failures is `visual.spec.js`, so the developer looks at it closely and then asks about recent flaky tests:

```text
Debug the failing test case "visual.spec.js" in TestDino
Find flaky tests in TestDino from the last 3 days
```

Test case debugging covers the case's details, its historical failures, its retries and its artifacts.

Finally, attention turns from the results to the test code. TestDino has an audit flow that runs on Playwright test code, and one prompt requests it:

```text
Run a TestDino audit on this Playwright spec
```